The sandbox report on a security analyst's Windows workstation says that a sensitive folder could not receive its block but is closed anyway. She wants to know how far to trust that.

In Anthropic Sandbox Runtime (srt), Windows support in alpha, the profile read grant opens parts of the user profile to sandboxed commands and writes a deny on excluded paths. The label `selfClosed` marks an exclusion whose deny cannot be written but whose own access list gives the sandbox account no read: neither on the object itself nor, for a directory, in what it hands down to objects created or already inheriting beneath it. It is closed without the deny.

The finding has a limit. It is established for the directory and what it hands down, not for every object already inside. One of those may carry an allow of its own, and an excluded store is not walked.